A drone-survey company has two codebases that will use Claude with tools: a PHP customer portal and a Rust service that processes flight data. The portal team also runs an MCP server with its mapping tools and has sketched glue code to expose them to Claude.

The glue code is unnecessary. The PHP SDK includes the tool runner, a beta helper that runs the tool-calling loop automatically, and it can turn an MCP server's tools into runner tools. The same is true of all seven Claude SDKs that have the runner: Python, TypeScript, Java, Go, Ruby, PHP and C#.

Rust is outside that list. The flight-data service uses the manual agentic loop: its own code calls the Claude API, detects tool use requests, executes the functions, sends the results back and repeats until Claude makes no further tool calls.